**`answered settings.read without next()`**

`answered settings.read without next()` is a Claude Code debug log line that follows a mod's name. It matters when the named mod runs before yours: in that case your own `settings.read` hook, the one that returns values when Claude Code reads settings, didn't run at the time the line was logged. Turn the named mod off. If you're in an organization that deployed that mod, ask your administrator to turn it off.